A startup founder built an agent in which one Claude model does the work and another advises it. He is moving the working model to Claude Fable 5.2 and wants to know whether the advising model can stay as it is.

That depends on which model it is. His setup uses the advisor tool, and Anthropic sets a condition on it: when the advisor tool is used with Claude Fable 5.2, the advisor has to be Claude Fable 5.2 or Claude Mythos 5.2. Any other advisor must be replaced as part of the upgrade. Mythos 5.2 is the same model as Fable 5.2, offered for organizations in the Cyber and Life Sciences Verification Programs. A startup outside those programs would choose Fable 5.2, model ID `claude-fable-5-2`, as the advisor.